**Giving an uploaded Skill a label people can read**

Darnell runs operations for a freight broker. His dashboard lists the instruction packages his team uploads to Claude, and he wants dispatchers to see "Carrier rate confirmations" there instead of a terse technical name.

When creating a Skill (files uploaded with a SKILL.md at their directory's root) through the Claude API's `POST /v1/skills`, he can send the optional `display_name` form field, a string or null. It is a human-readable, single-line label of at most 255 characters.

```bash
curl https://api.anthropic.com/v1/skills \
    -H 'Content-Type: multipart/form-data' \
    -H 'anthropic-version: 2026-10-21' \
    -H "Authorization: Bearer $ANTHROPIC_API_KEY" \
    -F 'files[]=@/path/to/file' \
    -F 'display_name=Carrier rate confirmations'
```

If he omits it, the label is derived from the `name` in the SKILL.md frontmatter, so every Skill object has a `display_name`. The label is not unique, so Darnell's dashboard looks Skills up by `id`.